# Placement notes: what each SPIRE helper touches when serving the Claude API

Two supporting programs sit around SPIRE when workloads use Workload Identity Federation to call the Claude API. One publishes public keys outward to Anthropic, and the other delivers tokens inward to the workload.

## The OIDC Discovery Provider

Facing outward, the provider serves a discovery document and a JWKS (the trust domain's signing keys) over HTTPS. TLS can end at a load balancer placed in front of it, or at the provider through built-in ACME support:

```text
acme {
    email        = "platform@example.com"
    tos_accepted = true
}
```

Facing inward, it can attach to SPIRE Server's API socket, which is privileged:

```text
server_api {
    address = "unix:///run/spire/sockets/private/api.sock"
}
```

A `workload_api` block, with `socket_path` and `trust_domain`, replaces that connection by obtaining the bundle from a SPIRE Agent's Workload API. Pick it when the provider should be kept away from the Server API, or when it runs on a node with no route to the Server.

## spiffe-helper

This utility writes the JWT-SVID, the workload's signed identity token, to a file. A JWT-SVID is a bearer credential, so the file's location deserves attention.

In Kubernetes, the helper is a sidecar. It gets the SPIRE Agent socket mounted from the host, and it shares an `emptyDir` volume with the application container. Setting `medium: Memory` on that volume means the token never lands on the node's disk. Each of the two containers mounts it at `/var/run/secrets/anthropic.com`.

On a VM or a bare-metal host, the helper runs as a system service alongside the workload, and both are pointed at one shared directory.